**Q: After updating our Claude Code self-hosted runner, the built-in `gh api` isn't available in sessions anymore. I assumed it was always on. What gives?**

Its default now depends on your settings. Claude Code 2.1.328 (November 19, 2026) changed the self-hosted runner's built-in `gh api` to be off by default where settings guard Claude's GitHub tools by name. If your settings do that, this change is the likely reason.

To turn it on, pass this option:

```
--use-anthropic-gh true
```

The off-by-default behavior was tied to that one condition, so check whether your settings guard Claude's GitHub tools by name before deciding to enable it.